**My Create Bundle Credential call in Claude Tag succeeded, so the secret must be valid, and I can read it back later to check. Yes?**

Neither part holds. When Create Bundle Credential in the beta Claude Tag API adds a credential to a Bundle, the secret is not tried against the service, so a successful call does not show that the secret works. No response returns the secret either, and that includes both read endpoints:

```
GET /v1/organizations/claude_tag/bundles/{bundle_id}/credentials
GET /v1/organizations/claude_tag/bundles/{bundle_id}/credentials/{credential_id}
```

The first, List Bundle Credentials, lists the Bundle's credentials newest first by `created_at`. The second, Get Bundle Credential, returns one credential. Both leave the secret out.